# Support thread: "My `ant` commands aren't reaching Google Cloud"

**Priya:** I exported `GOOGLE_CLOUD_PROJECT` and added `--google-cloud-base-url`, but the `ant` CLI still isn't using Claude Models on Google Cloud (Anthropic managed).

**Support:** Neither of those switches the CLI over, separately or in combination. It uses the offering once the project, the workspace ID or the location is set. The flags are `--google-cloud-project`, `--google-cloud-workspace-id` and `--google-cloud-location`. Environment variables work as well:

```bash
export ANTHROPIC_GOOGLE_CLOUD_PROJECT="my-project-id"
export ANTHROPIC_GOOGLE_CLOUD_WORKSPACE_ID="wrkspc_01AbCdEf23GhIj"
```

Update to the latest CLI version too, because a version without support ignores the `ANTHROPIC_GOOGLE_CLOUD_*` variables.

**Priya:** Do our SDK services read the same variables?

**Support:** They do. The SDK client, which is in beta, has two more: `ANTHROPIC_GOOGLE_CLOUD_LOCATION` and `ANTHROPIC_GOOGLE_CLOUD_BASE_URL`. Anything passed when the client is created overrides the matching variable.

**Priya:** We have services in TypeScript, Go and C#. What are the explicit names?

**Support:** TypeScript takes `project` and `workspaceId`, and PHP spells them the same way. Go uses `Project` and `WorkspaceID`. C# uses `GoogleCloudClientOptions.Project` and `GoogleCloudClientOptions.WorkspaceId`. For completeness, Python's are `project` and `workspace_id`, Java's are `.project()` and `.workspaceId()`, and Rust's are `.project()` and `.workspace_id()`.

**Priya:** One more. Should I change the location so that the model runs somewhere specific?

**Support:** No, keep it at `global`, which is also the default. The location is separate from where inference runs. Anyone who wants inference in the US only sets `inference_geo: "us"`, and it has to be present on each request.